**The `diff` mod and resumed sessions**

Claude Code's `diff` mod normally opens its pane of uncommitted changes by itself after the main loop's first successful edit. A resumed or continued session whose transcript already holds such an edit opens the pane on those same auto-open terms as soon as the terminal width is known. Here the mod departs from the built-in panel, which opens on the history it restores even when the tree lists nothing. The mod leaves that case to the next edit or shell command that lands.